**Q: Why doesn't the TRES onboarding open with a nice form for the company name and wallets? Other parts of the plugin have dashboards.**

That is deliberate. The tres-onboarding skill in the TRES Finance plugin tells Claude to keep the kick-off, meaning gathering context and presenting the roadmap, as plain chat text, and the same goes for the transitions between steps. It rules out show_widget, HTML widgets, interactive forms and AskUserQuestion widgets at those points. The stated reason is speed: building a widget just to ask for a name and a wallet list adds unnecessary latency. Visualizations are allowed later, when an individual sub-skill needs them, as with balance validation dashboards or recon gap tables.